Repeating a workspace ID on each call gets tedious in Python code that uses an organization-scoped Developer API key, which must name a workspace on every Claude API request. The Claude Python SDK lets you state the workspace once, at client creation, through `default_headers`. Per-request selection is also available: give `client.messages.create` an `extra_headers` argument containing the same `anthropic-workspace-id` entry.

```python
workspace_client = Anthropic(
    default_headers={"anthropic-workspace-id": "wrkspc_01AbCdEfGhJkLmNpQrStUvWx"},
)

message = workspace_client.messages.create(
    model="claude-opus-5-6",
    max_tokens=1024,
    messages=[{"role": "user", "content": "Hello, Claude"}],
)
```